An event organizer pastes a photo of a venue floor plan into a Cowork task in Claude Desktop and asks Claude to change the picture. She wants an edited file back, which means Claude needs the image as a real file to work on. She wonders whether she must first save it somewhere and point Claude to that location.

Claude Desktop v1.25927.0 (2026-08-04) covered this case in Cowork. That release added pasted and attached images to the session's uploads folder, so Claude can open and edit the actual file. Both routes were included: pasting the image into the message and attaching it. With that version she pastes or attaches the floor plan, describes the change she wants, and Claude has the file itself available in the uploads folder.